**Can you show the arguments for starting a conversational Claude Managed Agents session in Python? Also, my workspace isn't called "default".**

Load the agent and environment IDs from config or environment variables, then create the session. The same call starts an Outcome run:

```python
sessions.create(
    agent=AGENT_ID,
    environment_id=ENV_ID,
    async_tools={"type": "enabled"},
    resources=[...],
    vault_ids=[...],
)
```

Open the event stream before sending the kickoff, the message or event that starts the work.

To watch the session live, print its Console URL and replace `default` with your workspace slug:

```text
https://platform.claude.com/workspaces/default/agents/sessions/{session.id}
```